A high school science teacher asked Claude for a written lab handout one week and a little clickable calculator the next. A colleague used a single word for both, and he wonders how one term can cover such different things.

The word is "artifact." Kevin Martin's claude.com article "How the Claude Code team uses Artifacts" (December 16, 2026) defines an artifact as anything Claude makes for you. It can be a document, a dashboard, a prototype, or a small interactive tool, so the handout and the calculator both qualify. To make one, the article says to ask Claude and describe what you want to see, then request changes in plain language once the first version arrives. Its starter prompt is:

```
Make an artifact that shows [what you want to see].
```